Eight tabs make up the standardized workbook for a financial data pack: Executive Summary, Historical Financials, Balance Sheet, Cash Flow, Operating Metrics, Property Performance, Market Analysis and Investment Highlights. Property Performance is included only if applicable. All handling of the Excel file goes through the xlsx skill, whose documentation Claude is told to read first, an instruction marked critical. This structure comes from datapack-builder, a skill in the investment-banking plugin of anthropics/financial-services.